A write to the Claude Admin API's IP allowlist endpoint (beta) replaces the whole list. Any range missing from `ip_ranges` is removed, so one request can block an organization's users and its other systems. The safeguard is narrow: the API verifies only that the new list keeps the address the request comes from, and it does so only while the allowlist is on.